Samuel, a systems administrator at an online education company, has an inventory of the apps that each department uses. Before he plans central control of Claude's access to those apps, he needs to see which ones are covered.

The feature he is planning around is enterprise-managed authorization, which lets admins provision Claude's MCP connectors through their identity provider, starting with Okta. An MCP connector links Claude to another service. As of the general availability announcement in Anthropic's Claude changelog, the feature supports ten services:

- Asana
- Atlassian
- Canva
- Datadog
- Figma
- Granola
- Linear
- Notion
- Slack
- Supabase

Datadog, Notion, and Slack were added at general availability. Samuel compares the ten names with his inventory and marks the matches, such as Supabase for the developers and Canva for the course designers. Those are the connectors he can provision centrally on a Team or Enterprise account.